A hobbyist game artist, Tobias, wants to build his own animated background for the Claude Code desktop window and needs working code to learn from. He also has an older copy of a scene plugin installed from some time ago.

The Theme examples plugin, in Anthropic's `claude-plugins-official` repository, exists for this purpose. It is an example of what a plugin can do with the backdrop of the desktop window, the area behind the chat, and it is meant to be read, copied and changed.

Tobias has one step to take before using it. If his earlier copy is installed under the name `desktop-themes`, he must turn that one off first, because both plugins ask for the same two command names. The themes he chose in `desktop-themes` do not carry over, so he will need to pick them again, for example with `/custom-theme`.